Claude Managed Agents carries beta status everywhere it is offered, and its beta header value is:

```
managed-agents-2026-04-01
```

The Claude API supports it in beta. So do three other platforms: Amazon Bedrock, Claude Platform on AWS, and Claude Models on Google Cloud (Anthropic managed). None of the four lists the feature at any status other than beta.